Gardeners in several countries send a seed company photos of sick plants and ask what its PDF growing guides advise. The app must answer in the gardener's language, point to the passage used, appear as it is written, and save a tidy record to a database.

Claude Models on Google Cloud (Anthropic managed) supports each part:

| Need | Feature |
|---|---|
| Plant photos | Vision (images) |
| Growing guides | PDF support, Files API |
| Passages from the company's own lookup | Search results |
| Pointing to the passage | Citations |
| Several languages | Multilingual support |
| Text appearing live | Message streaming |
| Database record | Structured outputs, with typed structured output helpers |

Agent Skills are supported too, both custom and pre-built. None of these is marked beta. Supporting models appear in the **Availability** section of each feature's page.